**Q: My product manager wants to know two things from our Claude API latency testing: what we can get without paying more, and which tweaks actually mattered. Does the measured search answer those?**

It answers both. A measured search, which weighs many latency changes on your eval, picks two results. One is the best at no more than today's cost, which is what your manager is asking about first. The other is the best within the cost limit, the per-task ceiling agreed in the plan. After those are chosen, each kept change is removed once. Taking a single change out and measuring again shows that change's share of the result, so you can say how much each tweak contributed.